The Zoom plugin's Probe SDK runbook, in its step "Confirm Required Inputs", separates what Zoom Probe SDK diagnostics need from what they do not. According to the runbook, core Probe SDK diagnostics require no Zoom Marketplace credentials. Device IDs are a different matter: they are required for explicit audio input/output diagnostics and for camera diagnostics. The runbook is part of the partner-built Zoom plugin in Anthropic's knowledge-work-plugins repository.